An in-house privacy team covering the US and EU has a suggested watch set of twelve sources. On the European and UK side it takes in EDPB, ICO, CNIL and DPC Ireland (page watch). US coverage comes from the Federal Register filtered to the FTC and HHS/OCR, FTC RSS, CFPB, the California AG, CPPA (email) and the New York AG (page watch). IAPP and FPF add secondary coverage. This is the privacy-focused starter pack in the catalog for reg-feed-watcher, a skill in Anthropic's claude-for-legal regulatory-legal plugin.